An organization admin who wants to administer Claude's connections to MCP servers on a private network does that work in the Claude Console, under Manage, where the entry is called MCP tunnels. Anthropic's changelog announcement of May 19, 2026 named organization admins as the people who manage tunnels. It also set a condition on the research preview: access to MCP tunnels must be requested.